**The Drug research plugin**

Drug research is a Claude Science plugin in the **Claude Science: Life sciences** set. It covers ChEMBL, ClinicalTrials.gov, Drugs@FDA, Open Targets, openFDA, and PubMed. Its openFDA coverage includes drug labels, adverse event reports, recalls, shortages, and the National Drug Code Directory. In addition to covering those resources, the Drug research plugin builds a dossier on a disease or condition.